# How a tool reports failure in the Anthropic TypeScript SDK

In the Anthropic TypeScript SDK (`@anthropic-ai/sdk`), a tool built with the beta helper `betaZodTool` has a `run` function that does the work. The method `client.beta.messages.toolRunner()` passes the model's inputs to the right tool and sends the result back to the model. When the work fails, `run` tells the model by throwing a `ToolError`, a class exported from `@anthropic-ai/sdk/resources/beta/messages`.

```typescript
import { betaZodTool } from "@anthropic-ai/sdk/helpers/beta/zod";
import { ToolError } from "@anthropic-ai/sdk/resources/beta/messages";
import { z } from "zod";

const weatherTool = betaZodTool({
  name: "get_weather",
  inputSchema: z.object({ location: z.string() }),
  description: "Get the current weather in a given location",
  run: (input) => {
    if (input.location === "") {
      throw new ToolError("A location is required");
    }
    return `The weather in ${input.location} is foggy and 60°F`;
  }
});
```

The argument to `ToolError` is limited to two forms: a string, as above, or text blocks. The limit comes from the Claude API, which refuses an error tool result that carries any other kind of content.

A `run` function can also throw an ordinary JavaScript `Error`. In that case the SDK takes the error's message and turns it into a text content block.

A third path applies to tools from a Model Context Protocol (MCP) server that were converted with the SDK's `mcpTools()` helper. Such a tool may return a value that the Claude API doesn't support, for example a resource link or an unsupported MIME type. `toolRunner()` does not throw `UnsupportedMCPValueError` in that situation. Claude receives a tool result marked `is_error: true`.